**Claude Console billing as an alternative after a Claude Code login expires**

Claude Console billing is an option for Claude Code users whose claude.ai login has expired and who don't want to sign in to claude.ai again. Two cautions apply. First, continuing an existing conversation after the switch sends its earlier messages to the user's Console organization. Second, users on a Team or Enterprise plan should ask their administrator beforehand, since the organization may restrict which credentials they use.